**Claude Mythos 5 (encyclopedia entry)**

*Claude Mythos 5* is a language model from Anthropic, released on June 9, 2026. It is the same model as Claude Fable 5, offered under a separate name for defensive cybersecurity work. The two have identical specifications and identical prices, and Claude Mythos 5 can be used only by organizations that have passed one of Anthropic's verification programs. Anthropic describes it as the "most capable model for cybersecurity and biology research" and labels it "Verification required".

**Inputs and limits.** Requests can contain text and images, and the model answers in text. Its context window is 1M tokens. A response on the synchronous Messages API can be up to 128K tokens long.

**Knowledge.** Anthropic publishes two cutoff dates for the model, and both fall in January 2026. One is the training data cutoff. The other is the reliable knowledge cutoff, defined as the date through which a model's knowledge is most extensive and reliable. The release date therefore comes about five months after both cutoffs.

**Lifecycle.** The status of Claude Mythos 5 is Active (verification required). Anthropic has committed to a retirement date no sooner than June 9, 2027, one year after release; that date is a lower bound and not a scheduled shutdown. A successor exists: Claude Mythos 5.2 is the current Mythos model, and Anthropic provides a migration guide that covers what changes when moving from Claude Mythos 5 to Claude Mythos 5.2.

*See also:* Claude Fable 5, Claude Mythos 5.2, Cyber Verification Program.